**`thinking` and `output_config` on a Messages request (Python SDK)**

`thinking` and `output_config` are Messages request parameters in the Anthropic Python SDK. Passing `thinking={"type": "adaptive"}` turns on adaptive thinking, and `output_config={"effort": "high"}` sets the effort level. The Claude Cookbook cost optimization guide (August 9, 2026) sends both with its Opus baseline but leaves them out for Haiku, noting that Haiku takes neither thinking nor effort.

```python
r = client.messages.create(
    model=model,
    max_tokens=4096,
    messages=messages,
    thinking={"type": "adaptive"},
    output_config={"effort": "high"},
)
```